Coefficient SuperAgent, a plugin in the Claude marketplace, takes questions about company data in plain language. The example in its listing is "What was new pipeline by region last quarter?" The listing claims that SuperAgent answers such a question the way the company's data team would, and that it supplies the lineage to prove it. For each answer, SuperAgent shows the source data it queried and the filters and calculations it applied.